An app locked with Face ID or Touch ID has its widgets hidden by iOS, which explains why Claude may be absent from the Add Widget list; touching and holding the Claude icon and tapping "Don't Require Face ID" fixes it. If Claude shows up without a Widgets entry, install iOS 26.4 or iPadOS 26.4 or later and update the Claude app. A plan without the feature produces "This widget isn't available for this account." The feature in question is custom widgets in Claude for iOS, which Claude makes in a chat and which are in beta for Pro, Max, and Ultra plans.